The `content-creation` skill in Anthropic's marketing plugin treats Instagram and Facebook differently. Instagram captions should be visual-first, use storytelling hooks and line breaks for readability, and place hashtags in the first comment or at the end. For Facebook, the skill recommends a conversational tone. It says questions drive comments and that shorter posts, under 80 characters, get more engagement for links.